**We run our own Claude Code runners. Is there a record each time someone generates the key they use to join a pool?**

Yes, the Compliance API's `GET /v1/compliance/activities` returns it as `claude_code_runner_pool_secret_minted`. This activity records that a registration key was minted for a self-hosted runner pool, meaning the key that runners present in order to join that pool. The key itself is never recorded. What the activity carries are the string fields `jti` and `runner_pool_id`, plus two optional ones, `expires_at` and `label`. Keep it apart from `claude_code_runner_pool_proxy_key_minted`, which covers agent proxy keys, a kind of key that cannot register runners.